**I'm tired of re-explaining our conventions to Claude Code each time I open it. Where do I put them? We already have an AGENTS.md for another coding agent, if that helps.**

The place for them is CLAUDE.md, a markdown file where you store project-specific instructions, conventions and context that Claude should know every session. Claude Code gains access to it when you run `claude` in the project directory.

Your existing file does help. If a repository has an AGENTS.md written for other coding agents, Claude can read that in place of a CLAUDE.md. Conventions already recorded there can reach Claude Code without you writing a CLAUDE.md.